Scripts, imports, and alerts written for self-hosted Claude Managed Agents 0.15.0 or earlier need editing as part of an upgrade to a later release, such as 0.20.0. The affected ones are those that refer to a command or an SDK helper package by name. The cause is a rename: what those older releases called `cma-onprem` is now called `cma-server`.